The zoom-video-sdk-react-native skill in the partner-built Zoom plugin for Claude describes the architecture of Zoom Video SDK for React Native as a "provider + helper model", the subject of its page `concepts/sdk-architecture-pattern.md`. It also calls the React Native wrapper helper-heavy, listing helpers for audio, video, chat, share, recording and transcription, with an "etc." to show that there are more.